**Q: I keep seeing "Canary Data" among the Claude plugins. What does it actually do?**

Canary Data is a plugin listed on the Claude marketplace, aimed at investment research. According to its listing, it lets users do two things within Claude: generate new investment ideas, and perform in-depth analysis of any publicly traded business. The listing says this work draws on proprietary Canary datasets, along with Canary's intelligence and synthesis. The stated scope for company analysis is publicly traded businesses. These descriptions are the listing's own claims about the plugin, and the page offers an "Add to Claude" link for it.